**Q: So once I'm signed in to claude.ai, artifacts in Claude Code are guaranteed to work, right? I thought the login was the only gate.**

Not quite. A claude.ai login is required: without one that the session can use, Claude Code refuses to publish or read an artifact and shows `Artifacts need a claude.ai login`. You resolve that error by running `/login` and selecting **Claude account with subscription**.

Artifacts have other availability requirements besides the login, such as your plan, your model provider, and your organization's policy. If you have the right login and artifacts still aren't available in Claude Code, check those requirements next.